An administrator at a mobile game studio spends the morning setting up federation rules for build servers from his terminal. After a break, the same Claude Admin API requests that worked earlier come back with 401.

The likely cause is expiry. Interactive `org:admin` tokens, the OAuth tokens that the `ant` CLI issues after an admin sign-in for tasks such as managing Workload Identity Federation, are short-lived. The first remedy is to rerun the export in the same shell, which refreshes the token:

```bash
export ANTHROPIC_AUTH_TOKEN=$(ant auth print-credentials \
  --profile admin --access-token)
```

Should requests still return 401, he signs in again with the same login command he used originally and then repeats the export above:

```bash
ant auth login --profile admin --admin
```

If his original sign-in used `--scope "org:admin"` in place of `--admin`, that is the version to repeat.